**An A/B test across model families**

A sports-history publisher wants to compare several Claude models on book-length season recaps. Every candidate must be able to pick up a turn that pauses partway, so the editor needs a list of eligible model IDs before designing the test.

That capability is Resumable Messages, a beta (header `resumption-2026-10-08`) that continues a paused turn from a token. Fourteen models support it:

- **Fable:** `claude-fable-5-2`, `claude-fable-5-1`, `claude-fable-5`
- **Mythos:** `claude-mythos-5-2`, `claude-mythos-5-1`, `claude-mythos-5`
- **Opus:** `claude-opus-5-6`, `claude-opus-5-5`, `claude-opus-5`, `claude-opus-4-8`
- **Sonnet:** `claude-sonnet-5-6`, `claude-sonnet-5-5`, `claude-sonnet-5`
- **Haiku:** `claude-haiku-5-5`

The test can therefore draw a candidate from each of the five families, for example `claude-opus-5-6` against `claude-haiku-5-5`, with `"resumption": {"type": "enabled"}` on each request.